**Q: Testing went well, and I assumed my Sign in with Claude app would now be open to everyone. Is there a switch I need to flip?**

Passing your own tests doesn't open the app. To let any Claude user sign in, you publish it for Anthropic's review. Sign in with Claude is in beta, and publishing happens in the Claude Console:

1. Save pending edits on every tab of the app. The Console won't let you publish with unsaved changes.
2. On the app's page, click **Submit for review**.
3. Work through **Prove your domain** and **Include your connectors** if the dialog shows them.
4. Select the checkbox for accepting terms, if one appears.
5. Click **Submit for review** in the dialog to send it.